`/ip-legal:clearance` is the trademark first-pass skill in the ip-legal (IP Counsel) plugin of Anthropic's claude-for-legal GitHub repository. Its instructions tell Claude to end every clearance output with concrete recommended next steps, bucketed by what the triage found. The buckets cover knockout issues (intrinsic bars such as descriptiveness), similar marks found in the databases searched, no similar marks when no search ran, and similar marks whose senior mark is weak, old, in a different class or abandoned. One further recommendation applies in every case: a full clearance opinion from registered trademark counsel.